A cloud engineer whose company reaches Claude through Amazon wants to start a memory-reorganizing job using the AWS credentials already in her shell.

On Claude Platform on AWS, she creates a dream (Dreams API, beta), a job that rewrites a memory store from past sessions, at a regional endpoint with SigV4 signing:

```bash
curl https://aws-external-anthropic.$AWS_REGION.api.aws/v1/dreams \
    -H 'Content-Type: application/json' \
    -H 'anthropic-version: 2026-10-21' \
    -H 'anthropic-beta: dreaming-2026-04-21' \
    --aws-sigv4 "aws:amz:$AWS_REGION:aws-external-anthropic" \
    --user "$AWS_ACCESS_KEY_ID:$AWS_SECRET_ACCESS_KEY" \
    -H "x-amz-security-token: $AWS_SESSION_TOKEN" \
    -H "anthropic-workspace-id: $ANTHROPIC_AWS_WORKSPACE_ID" \
    -d '{
          "inputs": [
            {"type": "memory_store", "memory_store_id": "memstore_..."},
            {"type": "sessions", "session_ids": ["sesn_..."]}
          ],
          "model": "<supported model ID>"
        }'
```

The `--aws-sigv4` and `--user` options sign the request with her access key and secret. Her session token goes in `x-amz-security-token`, and the workspace is named in the `anthropic-workspace-id` header. The memory store and sessions must belong to that workspace.